**The session budget's effect on open workflow runs**

The session budget in Claude Managed Agents (beta), an amount given in cents so that "500" means $5, pauses every open workflow run once it is reached. A workflow run is the execution of an agent-written program whose agents work in session threads. The session then reports `idle` with `budget_reached`; when a tool call is also waiting, it reports `requires_action` instead. Requests already under way aren't cut off, so each working thread finishes its current model request, and the run can go past the budget by one request per working thread.